An update that says nothing about the advisor model leaves it in place on a Claude Managed Agents (beta) agent whose type is already `multiagent_20261001`, which Amazon Bedrock doesn't offer. Omitted settings retain what was stored, so `subagents` and `workflows` can stay out of the request unchanged. Only the move from `coordinator` resets omitted settings to defaults. Ending consultations means naming the `advisor` setting and disabling it:

```json
"advisor": { "type": "disabled" }
```